Some of Hana's tools only look up customer orders for her online pottery store, while others cancel them. She wants each tool to carry a label saying what kind of action it performs.

Anthropic's mcp-builder skill, kept in the anthropics/skills GitHub repository, includes such labels in its checklist for tools. The skill is a guide for building MCP (Model Context Protocol) servers, which let LLMs reach external services through tools. In Phase 2, Implementation, it lists four annotations for each tool, and each one takes a true or false value:

- `readOnlyHint`
- `destructiveHint`
- `idempotentHint`
- `openWorldHint`

The annotations belong to the per-tool step, next to the input schema, output schema, description and implementation. Hana would go through her order lookup tool and her cancellation tool separately and decide true or false for all four on each.